**How was the diagnostics-as-a-tool variant evaluated in single-agent-loop-kit's support-desk example? Command, model, date?**

The v1 variant of the support-desk as-tool run, which calls the `diagnostics` subagent as the tool `diagnose_device`, was evaluated with this command:

```
python3 evals/run_eval.py --variant v1 --reps 2
```

The `--reps 2` setting gave two repetitions of every task. The run took place on 2026-10-09, from 13:50 to 14:06 UTC, using claude-opus-5, and it finished with 0 harness errors. The comparison point for v1 was the `baseline` variant.